**The `state` attribute of `anthropic_beta_organization_webhook`**

`state` is a read-only String on `anthropic_beta_organization_webhook`, the data source for an organization-owned webhook endpoint in the Anthropic Terraform provider (public beta). It says whether deliveries are sent to the endpoint, and its available values are "disabled" and "enabled". Terraform does not change `state`. Disabling an endpoint, or enabling it again after the API disables it, is done through the API.